Booking a court is the one action a tennis club's agent hands to the club's own C# backend. That backend assumes a request always shows up before its answer, so it acts on each request without checking whether it was settled.

Claude Managed Agents (beta) doesn't keep to that order. The server's result for a custom tool call, a `BetaManagedAgentsUserCustomToolResultEvent`, can arrive in the stream ahead of the call itself. Record each `CustomToolUseID` that has a result, drop it from the approved calls waiting to run, and skip any call whose ID is recorded:

```csharp
Dictionary<string, BetaManagedAgentsAgentCustomToolUseEvent> approved = [];
HashSet<string> closed = [];

// In the switch on e.Value:
case BetaManagedAgentsUserCustomToolResultEvent result:
    approved.Remove(result.CustomToolUseID);
    closed.Add(result.CustomToolUseID);
    break;
case BetaManagedAgentsAgentCustomToolUseEvent call when !closed.Contains(call.ID):
    // check the permission, then run or ask
    break;
```

A booking that already has a result is then never run.